A pull request adds a live status line to a board-game rules assistant. Its description template has a field for the data-retention eligibility of any Claude feature being introduced, and the developer guessed "not eligible" on the theory that beta features are left out.

The guess is wrong for this feature. The status line uses progress updates, the short notes that Claude writes between tool calls on what it found and what it does next. Progress updates are in beta and are also eligible for zero data retention (ZDR). The eligibility has a qualifier that belongs in the field as well: restrictions apply to Covered Models.

An accurate entry reads "eligible for ZDR; restrictions apply to Covered Models." The change itself, on the Messages API with a supported model such as `claude-sonnet-5-5`, sets `thinking.display` to `"updates"` and sends the `thinking-display-updates-2026-08-18` beta with each request.